A shift supervisor learns that the investigation into a bad batch mentions which of her people held the parts. She wants to know if the customer will read that name.

By default, no. The root-cause-capa skill in Anthropic's Claude for Manufacturing plugin removes operator and technician names when an internal 8D problem-solving report is redacted for a customer. Its reasoning has two parts. The customer needs to know that a work-instruction gap existed and has been closed, and the name of the person on shift is not needed for that. Also, once a name is in a document that leaves the building, nobody controls where it goes.

The skill's example is a D3 entry: "Held at cell B by R. Nunes" becomes "Held at the cell", and the change is listed in the redaction diff with the reason Personnel.